**My MCP server's skill listing came back with two entries called `refunds`. Should my host keep the first or the last?**

Keep both. Under the Model Context Protocol (MCP) Skills Extension proposal (SEP-2640, Final status, created 2026-04-23), when two entries in one `skills/list` result collide on `name`, the host application MUST disambiguate them. Silently dropping one entry is not allowed, and neither is silently preferring one.

The proposal suggests using the path segments that differ. If the two Agent Skills live at `acme/billing/refunds` and `acme/support/refunds`, the segments `billing` and `support` tell them apart, and your host can present them that way. Path segments are offered as an example, while the disambiguation itself is mandatory. Each entry still has its own `uri`, which identifies the skill within that server.